Lena manages an engineering team whose company uses a Console organization for the Claude API. She wants to see only the invitations that went to people with a technical role, and she needs the exact role names to type.

List Invites (`GET /v1/organizations/invites`, in the beta organization API) filters by role through the repeatable `roles[]` query parameter. For Console and API organizations, it accepts five values: `user`, `developer`, `billing`, `admin` and `claude_code_user`. Repeated values are OR'ed, so this call returns invites with either of two roles:

```bash
curl -G https://api.anthropic.com/v1/organizations/invites \
    -d 'roles[]=developer' \
    -d 'roles[]=claude_code_user' \
    -H 'anthropic-version: 2026-10-21' \
    -H "Authorization: Bearer $ANTHROPIC_API_KEY"
```

That five-value list applies only to Console and API organizations. Names such as `owner` or `membership_admin` belong to the separate set that Claude Enterprise organizations accept.